**Fixing a macOS `EPERM` working-directory error in Claude Code**

When Claude Code reports `EPERM` for its working directory on macOS, begin with a terminal restart:

1. Quit the terminal app with Cmd+Q.
2. Open it again and return to the folder.
3. Run `claude`.

If `ls` in that folder still fails, open **System Settings > Privacy & Security > Files and Folders**, turn on the folder for your terminal app, and reopen the terminal.